**Pull request review: a YAML routing file for Claude Haiku 4.5 across clouds**

The submitted file, which belongs to the application, reuses one string everywhere:

```yaml
claude_api: claude-haiku-4-5
amazon_bedrock: claude-haiku-4-5
bedrock_runtime: claude-haiku-4-5
claude_platform_on_aws: claude-haiku-4-5
google_cloud_google_managed: claude-haiku-4-5
google_cloud_anthropic_managed: claude-haiku-4-5
microsoft_foundry: claude-haiku-4-5
max_output_tokens: 64000
```

**Lines that can stay.** Claude Platform on AWS and Microsoft Foundry both identify the model as `claude-haiku-4-5`. The Claude API line is valid too, since that string is a convenience alias there. It resolves to the pinned snapshot `claude-haiku-4-5-20251001`, and I would write the snapshot so the file names the exact model ID.

**The two Bedrock lines.** Amazon Bedrock adds a prefix, giving `anthropic.claude-haiku-4-5`. Amazon Bedrock (bedrock-runtime) has a longer form, `global.anthropic.claude-haiku-4-5-20251001-v1:0`. AWS therefore accounts for three distinct IDs.

**The two Google lines.** Claude Models on Google Cloud depends on who manages it. Google managed joins the date with `@`, while Anthropic managed uses a hyphen and matches the Claude API snapshot.

**The last line.** A typed-in limit is avoidable, because the Models API lets code query the limits and capabilities of Claude Haiku 4.5.

Requested version:

```yaml
claude_api: claude-haiku-4-5-20251001
amazon_bedrock: anthropic.claude-haiku-4-5
bedrock_runtime: "global.anthropic.claude-haiku-4-5-20251001-v1:0"
claude_platform_on_aws: claude-haiku-4-5
google_cloud_google_managed: "claude-haiku-4-5@20251001"
google_cloud_anthropic_managed: claude-haiku-4-5-20251001
microsoft_foundry: claude-haiku-4-5
```